Among its on-demand sessions, the Anthropic and Google Cloud webinar series "Build faster with Claude on Google Cloud" has two that concern Claude Code. The first is titled "Ship Code Faster with Claude Code on Vertex AI". The second is "How to control costs and show ROI for Claude Code on Google Cloud", where ROI means return on investment.